**`print(response.content)` didn't give me the clean summary string I expected after asking Claude about an uploaded report. How do I get at the words?**

In the Messages API, `response.content` is a list of content blocks rather than one string, and that also holds when the request refers to a document stored in the Files API. In the Python SDK, loop over the blocks, keep those whose `type` is `"text"`, and read each one's `text`:

```python
response = client.messages.create(
    model="claude-opus-5-6",
    max_tokens=16000,
    messages=[{"role": "user", "content": [
        {"type": "text", "text": "Summarize the key findings in this report."},
        {"type": "document",
         "source": {"type": "file", "file_id": uploaded.id}},
    ]}],
)
for block in response.content:
    if block.type == "text":
        print(block.text)
```

In this example, `uploaded` is the result of an earlier `client.files.upload()` call, and its `id` is the file ID.